**I need to cross-check our existing software subscriptions against the platforms partnered for Claude OpenTelemetry export. What are all the names?**

Anthropic has 19 partners for Claude OpenTelemetry traces: Datadog, Dynatrace, Elastic, Grafana Cloud, Honeycomb, New Relic, Splunk, Sentry, Amazon CloudWatch Omni, Databricks, Snowflake, Mixpanel, PostHog, Arize AI, Braintrust, Langfuse, LangSmith, Pydantic Logfire and Raindrop.

If none of them matches a subscription you hold, check whether one of your current tools accepts the OpenTelemetry Protocol (OTLP). Any platform that does can receive the traces that the Claude API and the Anthropic SDK produce for Messages API requests, tool uses and Managed Agents sessions, so these 19 names aren't a closed list of destinations.